Anthropic's September 24, 2025 announcement of Claude in Microsoft 365 Copilot gave three examples of in-depth work for Researcher, Microsoft's reasoning agent, when powered by Claude Opus 4.1. They were building a detailed go-to-market strategy, analyzing emerging product trends, and creating a comprehensive quarterly report. For such work, users could now select their preferred model.